**Why would `claude --cloud` claim my branch isn't on GitHub, and do I have to start over when it does?**

Claude Code prints `Branch <name> is not on GitHub` when, for example, you never pushed the branch, or GitHub deleted it after its pull request merged. The cloud session starts anyway, from the point the line names: a pushed commit from the branch's history or the default branch.

Whether to restart depends on that starting point. If it contains what your task needs, carry on with the session as it is. If it doesn't, push the branch and start a new cloud session, which then clones your branch.